**150k feels late for my agent. Can Claude start summarizing around 80,000 tokens instead?**

Yes. For threshold compaction in the Claude Messages API (beta, header `compact-2026-01-12`), the starting point is the `trigger` field of the `compact_20260112` edit:

```python
context_management={
    "edits": [
        {
            "type": "compact_20260112",
            "trigger": {"type": "input_tokens", "value": 80000},
        }
    ]
}
```

In the Python SDK this argument goes to `client.beta.messages.create`. A value of 80,000 is valid because the floor is 50,000 tokens, and nothing lower is allowed. Omitting `trigger` gives you the default of 150,000. The `type` inside `trigger` has exactly one supported value, `input_tokens`, so the threshold is always a count of input tokens.